**I'm a bit nervous about typing `/code-review ultra` and getting charged for something huge. Does it just start? And will my session be locked while it runs?**

In an interactive terminal session, Claude Code asks first. Before launching ultrareview, its research-preview multi-agent cloud review, it shows a confirmation dialog with two things: the review scope, and either your remaining free runs or the estimated cost. When you're reviewing a branch, the scope includes the file count and line count, so you can see how big the review is.

Your session isn't locked. Once you confirm, the review continues in the background and you can keep working in the same session. Pricing may change based on feedback during the preview.